Nicholas Lin, Head of Product for Financial Services at Anthropic, commented on the connection between Claude and Chronograph, a portfolio monitoring platform for private equity investors. He said, "The private capital industry generates massive amounts of portfolio data, but traditional tools often create friction in accessing insights." In Lin's view, linking Chronograph's platform with Claude's interface enables institutional investors to unlock the full potential of their data and move "from data retrieval to strategic insight in seconds."